**Sorting a wish list into the right features**

Product manager Yuki has five requests for her library system's Model Context Protocol (MCP) server and must tell engineers what to build for each. The decision table in the `resources-and-prompts.md` reference of Anthropic's `build-mcp-server` skill maps goals to features:

| Goal | Use |
|---|---|
| Let Claude fetch something on demand, with parameters | Tool |
| Expose browsable context (files, docs, schemas) | Resource |
| Expose a dynamic family of things (`db://{table}`) | Resource template |
| Give users a one-click workflow | Prompt |
| Ask the user something mid-tool | Elicitation |

Searching the catalogue by author becomes a tool. The lending policy document becomes a resource, and access to any database table becomes a resource template. A one-click reading-list request becomes a prompt. Asking which branch to use while a hold is being placed calls for elicitation, covered in the skill's `elicitation.md`.